**How do I get zero data retention on Claude Platform on AWS, or on the Anthropic managed Google Cloud option?**

Ask your Anthropic account representative. Zero data retention (ZDR), under which prompts and responses aren't stored at rest after the response returns apart from legal or misuse-related needs, is available on request on both Claude Platform on AWS and Claude Models on Google Cloud (Anthropic managed). Both follow the same data retention policy as the first-party Claude API, with Anthropic as the data processor. ZDR is enabled per organization, so your account team must enable it for each new one.

Check the product name carefully. On Amazon Bedrock and Claude Models on Google Cloud (Google managed), the cloud provider is the data processor, and its own retention documentation applies.